**Right or wrong? Six first moves when linking a cloud account in Anthropic's Verification Portal**

Each line describes something that a person did at the start of a link, followed by a verdict.

**A user who signs in to the Claude Console through AWS clicks Open Verification Portal on the Grants or Programs page.** Right. That is the route for people who sign in to the Console through AWS or Google Cloud. Others sign in at https://portal.anthropic.com.

**A company without any Anthropic organization gives up on linking.** Wrong. It can create a free account in the portal and select **Company or organization**.

**An engineer enters a Google Cloud project number in the Link account form.** Wrong. The form at https://portal.anthropic.com/linked-accounts wants the project ID. For AWS it wants the 12-digit account ID, and for Microsoft Azure both the subscription ID and the directory (tenant) ID.

**An admin links the standard AWS account associated with a GovCloud (US) account, reasoning that only GovCloud itself is special.** Wrong. Both the AWS GovCloud (US) account and its associated standard account call for contacting the account team first.

**An owner pauses because the account has a data retention exemption.** Right. An existing exemption or existing zero data retention (ZDR) is a reason to contact the account team. So is offering ZDR to end customers, and so is use of the account by another of the company's Anthropic organizations.

**A team that wants ZDR on Amazon Bedrock for its own use asks the account team how to start.** Right. ZDR for end customers and Enterprise Frontier Safeguards on Amazon Bedrock each have a separate procedure, with the link started from AWS.